**Rather than invent an eval harness from scratch for my Claude ticket router, is there worked material I can study?**

Yes. Anthropic's classification recipe offers more example code along with detailed eval guidance for classifiers built with Claude, and a ticket router is one such classifier. It is at https://platform.claude.com/cookbook/capabilities-classification-guide. The same recipe also details an approach for highly variable tickets: using a vector database to run similarity searches over a dataset of examples and retrieve the most relevant ones for each query. That technique has been shown to raise accuracy from 71 percent to 93 percent.